A food-delivery support agent tracks a refund. The code told Claude that the refund was in progress and later that it was complete. A delayed notification from the payment system then arrives, the code forwards it as one more answer to the same call, and the request is refused.

Async tools on the Claude Messages API let a call take a running result (`status: "running"`) and later results, but the final result closes the call. When a running result, a final result, and then another result arrive for one call, the API returns the 400 error `was sent after the call ended`.

The developer drops the result that followed the final one. Claude doesn't receive the dropped output, so if the notification matters, a later tool call can return it, for example, a call to a tool that reports the refund's status.